**Q: I've got Zoom access tokens for my web app's users. Where is it safe to put them, and what should I avoid?**

The authentication guide of the Zoom plugin for Claude gives two recommendations and two warnings. It says to encrypt tokens at rest, and for web apps to use secure, httpOnly cookies:

```javascript
// DO: Encrypt tokens at rest
const encryptedToken = encrypt(accessToken, encryptionKey);
await db.tokens.save({ userId, encryptedToken });

// DO: Use secure, httpOnly cookies for web apps
res.cookie('zoom_token', accessToken, {
  httpOnly: true,
  secure: true,
  sameSite: 'strict',
  maxAge: 3600000
});
```

It warns against storing tokens in `localStorage` and against logging them. Calls like `localStorage.setItem('zoom_token', token)` and `console.log('Token:', accessToken)` are both marked as bad in the guide.